Lena's project-status bot talks to her team's issue tracker through an external tool server that needs a login. Her Claude Agent SDK code keeps the server's setup and its credentials together in one block. While porting to Claude Managed Agents (beta), she looks for the matching single spot and needs to know how the pieces are arranged.

That tool server is an MCP server. The Agent SDK configures and authenticates such servers in one place, the `mcp_servers` option (`mcpServers` in TypeScript). Managed Agents divides the job in two. The servers are declared on the agent, the definition created with `client.beta.agents.create(...)`. The credentials are provided through a vault on the session, which is created with `client.beta.sessions.create(...)`.

Lena therefore splits her old block: the issue tracker's server declaration moves to the agent, and its credentials go into a vault that the session uses.